`workflows: {type: "enabled"}`, part of the `multiagent` setting, turns on dynamic workflows in Claude Managed Agents, the feature for jobs that split across agents or have many pieces. It is left out of the config for simple jobs. It is also left out when the agent's cost has to be kept down or the user has said not to use workflows. The cost concern comes from the fact that each agent in a workflow run consumes tokens.